`work_center` / `work_center_verbatim` is a required pair of columns on the `routings` and `operation_actuals` tabs of the claude-for-manufacturing consolidated dataset. It is paired like a join key but is not one of the six join keys. The `cell` column comes from the machine class to work center map in the Plant context; with no map it is null, and the report says so. `actual_setup_hours` and `actual_run_hours` are null where the input lumps setup and run into one figure, and `confidence_reason` then says the split is unknown.